The `ant` CLI serves two purposes for Claude Managed Agents (beta). First, `ant apply` keeps agents, environments and skills as version-controlled files, working with `claude-lock.json`, where it records an agent's ID. Second, the CLI drives the API from the shell, offering `--transform` and `@file` inlining. To change an agent managed this way, edit its file and re-run the command, because an update made outside the files makes the next `ant apply` refuse to run.